Before a veterinary clinic network commits engineering time, its lead developer has one question: can code, rather than a person clicking through screens, read and edit the Claude setups attached to the clinics' Slack channels?

The Claude Tag API covers this. It reads and changes Claude Tag Bundles, which are named objects that carry a description and instructions and that attach to a Slack channel or Slack workspace. Two conditions decide whether the project can start. First, the API is available to Claude Enterprise organizations only, so the clinic network has to be one. Second, the API is in beta, and its beta header is `experimental-claude-tag-2026-10-21`. The developer should confirm the organization type first, then use that exact header value in the integration and note in the project plan that it depends on a beta feature.